Your servers are getting a new outbound range, and the Claude IP allowlist has to follow without blocking them. Leave the old entry in place while you add the new one through the Admin API (beta). After roughly 15 minutes, check the real apps and traffic from the new range. A successful call to `/v1/organizations/ip_allowlist` proves nothing here, because those endpoints pick up changes in seconds. Then shift the traffic, and delete the old entry from an address that remains listed. That completes the four-step range migration.